# Unencrypted credentials for plugin connectors

An unencrypted file is where a user's sign-in ends up when someone on a Windows or Linux device signs in to a remote MCP server that a plugin brings to Claude Desktop on 3P. These servers show up in the app as connectors, listed under **Connectors** on the plugin's page, and the lack of encryption applies to sign-ins to these plugin servers.